A birdwatching app's agent uses a server tool alongside a client tool of its own that reads the user's sightings log. Its tool loop returns each result together with a short text nudge, "Mention the nearest trail." After the move from Claude Opus 5.5 to Claude Opus 5.6, some turns fail with a 400 error.

Claude Opus 5.6 calls server and client tools together in one response more often than Claude Opus 5.5 does. The Messages API has a strict rule for answering such a response: the reply must contain only `tool_result` blocks, the blocks that carry a tool's output back to the model. Anything else makes the request return a 400 error.

The fix is in the loop. When a response calls both kinds of tool, send the `tool_result` blocks alone and leave the trail reminder out of that reply.